Nadia pressed `←` in a Claude Code conversation, landed on the list of background sessions, and isn't sure which key gets her out.

That list is agent view, a research-preview feature. `Esc` closes the peek panel (the quick look at one session), clears the input, or exits. On Claude Code v2.1.323 or later, clearing a prompt takes two presses. Because she arrived by backgrounding her session with `←`, the final `Esc` returns to that conversation instead of exiting. With vim editor mode on, `Esc` in the input switches from INSERT to NORMAL mode and keeps the text.

To exit, she can press `Ctrl+C` twice; a single press clears the input, or clears the selection while text on screen is selected. On v2.1.311 or later, `Ctrl+D` twice on an empty dispatch input also exits. Her sessions keep running afterward.